Four Sonnet models and seven Opus models can have a prompt measured on the Claude API before it is sent. The Sonnet group runs `claude-sonnet-4-6`, `claude-sonnet-5`, `claude-sonnet-5-5` and `claude-sonnet-5-6`. The Opus group runs `claude-opus-4-5-20251101`, `claude-opus-4-6`, `claude-opus-4-7`, `claude-opus-4-8`, `claude-opus-5`, `claude-opus-5-5` and `claude-opus-5-6`. They are not the only ones, since every active model on the Claude API supports the feature involved, token counting (`messages/count_tokens`).